**I went looking for a PATCH or DELETE on some `/budget` path in Claude Managed Agents. How are spend caps edited or dropped over HTTP?**

Both operations are a `POST` to the session itself, `https://api.anthropic.com/v1/sessions/$SESSION_ID`, with the `anthropic-beta: managed-agents-2026-04-01` header. The body decides which one happens.

To change the cap, send a new budget object (here $40.00, as `amount` is in cents):

```json
{ "budget": { "type": "limit", "max_list_cost": { "amount": "4000", "currency": "USD" } } }
```

The new figure must be above the list cost that the session has consumed so far.

To remove the cap altogether, send:

```json
{ "budget": null }
```

Treat the second body with care. Removal is permanent, and that session can never be given a budget again.